**`new_tab`, `switch_tab`, `list_tabs` and `close_tab`**

`new_tab`, `switch_tab`, `list_tabs` and `close_tab` are the four tab members (actions) that a driver can implement for the beta browser toolset in Anthropic's Python and TypeScript SDKs. Their return values are:

- `new_tab` and `switch_tab`: a tab entry
- `list_tabs`: a list of tab entries
- `close_tab`: nothing

What Claude reads from any of the four is only the `browser_state` block, which the SDK builds from the driver's state report.